**Q: My Claude Code mod displays Arabic labels. Is there any support for right-to-left text, or do I have to pad the rows myself?**

There is built-in support. On October 14, 2026, Claude Code 2.1.300 added a `dir` prop to a mod's `Text` element for right-to-left text. On Windows and in VS Code's terminal, the rows of that `Text` read in the right-to-left direction and sit flush right, so they line up against the right edge without manual padding. Those two environments are the ones named for this behavior. Use `claude --version` to check whether your installation has reached 2.1.300, the version where the prop arrived.